**I can't find a project on my Claude Projects page**

*My manager swears there's a project I should be able to open, but it isn't in my list. Where else could it be?*

You may be looking at only one of the tabs. The Projects page in Claude, at claude.ai/projects, has three: "Your projects," "Organization," and "Shared with you." The first lists the projects you created yourself, so a project your manager made won't show there. "Organization" lists projects that other members have shared with your organization. Whenever a project seems to be missing, check all three tabs, including "Shared with you."